**Saved a new effort level, but the session didn't change**

If a TypeScript Agent SDK session continues at its old effort level after you stored a new default, that is the expected behavior. Persisting `effortLevel` with `updateSettings()` (the `"userSettings"` source, SDK v0.3.277 or later) affects the file on disk and the later sessions that load it, not the session in progress. Changing both takes two calls on the `Query` object. The second one, which updates the live session and works only in streaming input mode, is `applyFlagSettings()`, as in `applyFlagSettings({ effortLevel: "xhigh" })`.